**Q: I'm new to Claude Managed Agents. If I want the Sentry triage report every weekday morning, do I have to leave my laptop or a server running?**

You don't need either. Scheduling is handled by a deployment, which bundles the agent, the environment, the vault holding its credential and the initial user message together with a cron schedule. Sessions start themselves on Anthropic's infrastructure when the schedule fires.

Anthropic's Sentry triage quickstart, in the claude-quickstarts repository, puts it this way: "A deployment is the whole host process." Once you have run `deploy.py`, nothing runs on your machine. The quickstart's schedule is `0 9 * * 1-5`, and each session writes `TRIAGE_REPORT.md`.